**Worked Example: Asking Claude Design to Build the Tool You Need**

Nate Parrott, an Anthropic product designer and the builder of Claude Design, uses the product to explore, iterate on and share visual ideas early, from product prototypes to slide decks and animations. Several projects in his July 24, 2026 article, written during the product's beta, involved having Claude Design build an editor or a set of controls that he then operated himself.

**The problem.** The project was the intro animation that plays when a person signs up for Claude Design, and Parrott is not an animator.

**Step 1.** Instead of producing the animation directly, he had Claude Design build him a bespoke video editor.

**Step 2.** He used that editor to make the animation. The result was therefore made in the tool itself, but indirectly.

**The same approach elsewhere.** For a subway-times app, Parrott had adjustable animation controls that let him dial in the physics of the motion. For an app's color scheme, he asked Claude for Instagram-style controls, with sliders and presets, so that he could tweak colors without describing them in words. He and two teammates, Helen and Andrew, also riffed inside the tool on a new design for the Claude Design editor. Parrott said it would not ship as-is and served to explore what the product could become.

**A limit to keep in mind.** Claude Design contains no image model and isn't built for image generation, which makes logo design a poor use of it. Parrott recommends importing the logo and assets you already have. More generally, Claude offers options and starting points in place of a blank canvas, and the person decides which version, or which mix of versions, is good.